The mapper URL change is one of four configuration tests for a Keycloak realm that accepts grants signed by a self-hosted Claude Managed Agents deployment. The administrator changes the MCP server's URL in the mapper of every scope, then has the test agent call a tool. The session's deployment log must contain `did not accept`. This change covers the test with another audience. It can stop any agent, and once it is undone, the same call must work again.